**`--add-dir` folders and subagent hook trust in Claude Code**

`--add-dir` adds a folder to Claude Code, but a folder from outside your trusted workspace's repository doesn't inherit that workspace's trust grant for subagent hooks. The frontmatter hooks of subagents in the added folder's `.claude/agents/` directory need the folder to be trusted separately. Until you do that, those subagents still run, and Claude Code skips their frontmatter hooks.